**Q: Oops: my first `tool_result` for an indexing job said "in progress" but had no `status` field. Can I still post the real output under the same `tool_use_id`?**

**A:** No. On the Claude Messages API, a first result with no `status` is a final result, whatever its `content` says, so that call accepts no late results. A call accepts them only when its first `tool_result` has `status: "running"`. The other two values, `completed` and `failed`, mark the call as ended and don't make it async. For future calls, send this first:

```json
{ "type": "tool_result", "tool_use_id": "toolu_01", "status": "running", "content": "Indexing job idx-12 is still running." }
```

A request that contains a running or late result also needs the wait tool, `wait_20261101`, in `tools`.